**Hand-written loop or tool runner: who returns Claude's reasoning?**

Someone has to give Claude its earlier reasoning back once a tool has run, because the next request continues a response that is already under way. A developer who writes the loop by hand against the Claude API, with a thinking model such as Claude Opus 5.5, does this by resending the prior assistant message complete, leaving all reasoning content in the order it arrived. That content comes in two block types, `thinking` and `redacted_thinking`, and both belong in the resent message. The component that takes over this job automatically is the tool runner.